**The `status` field of `tool_result`**

In the Claude API, `status` on a `tool_result` block reports the state of a tool call and takes one of three values. `running` means that the call is still going and accepts more results, which is how a custom tool call becomes async. `completed` means that the call has ended, the same as a block with neither `status` nor `is_error`. `failed` means that it ended with an error, the same as `is_error: true`.

```json
{
  "type": "tool_result",
  "tool_use_id": "toolu_01",
  "content": "Started job 12. The tests are still running.",
  "status": "running"
}
```